Anthropic's Covered Model policies govern data handling, privacy, and access, and their scope is limited to Claude models that have been designated as Covered Models. A Covered Model is one whose capabilities warrant additional safeguards, such as Claude Fable 5 or Claude Mythos 5. Every other Claude model keeps operating under the customer's existing agreement with Anthropic and the retention settings the customer has configured.